The developer of a grant-discovery tool for nonprofits has a helper agent that should look through shared files and the web without editing anything. So far, her only safeguard is a prompt line saying "don't change files."

In Claude Managed Agents (beta), she can restrict the tools themselves. The `agent_toolset_20260401` toolset has a `default_config` for its defaults and a `configs` list for named tools. Setting `"enabled": False` in the default and enabling chosen names in `configs` produces an allowlist. This matters because all agents in a multiagent session share one container and filesystem.

She passes this to `client.beta.agents.create` in Python:

```python
tools=[{
    "type": "agent_toolset_20260401",
    "default_config": {"enabled": False, "permission_policy": {"type": "auto"}},
    "configs": [{"name": n, "enabled": True}
                for n in ("read", "glob", "grep", "web_fetch", "web_search")],
}]
```

These five tools make a read-only researcher.